**Is a nickname for a file good enough?**

*Beginner question. Around the office we just call it "the helper file". Can I talk that way when I ask Claude to review code with its file editing tool, or do I need to type the location?*

Type the location. Prompts for the Claude API's text editor tool (`str_replace_based_edit_tool`), which lets models such as `claude-opus-5-6` view and edit text files, should state file paths explicitly. This matters most when you work with multiple files or with files in different directories.

Compare two requests:

* Less helpful: "Review my helper file"
* Better: "Can you check my utils/helpers.py file for any performance issues?"

The second request gives the directory and file name, `utils/helpers.py`, and also says what to look for.